**Ninety seconds after pressing pause**

A solar installer's quoting agent runs on self-hosted Claude Managed Agents. The on-call developer paused it after it ran a script from an unfamiliar supplier site. Ninety seconds later the session still reads `pausing`, and he wonders whether to keep waiting.

He should stop the sandbox by hand. The sandbox is where the session's code runs, and two signs call for a manual stop:

- You suspect that the sandbox is compromised.
- Its session is still `pausing` after a minute.

Either sign is enough, and he has both. Waiting is risky because compromised code can freeze its worker and keep running with the sandbox's network access, so a pause doesn't always stop it. The manual procedure starts from a paused agent, then stops the sandbox, force-stops the session's work item (its entry in the environment's queue), and revokes and replaces credentials.